Two checks come before pushing Claude Sonnet 5.5 above `high` token spending. First, evals should demonstrate that quality improves. Second, the request must not carry `thinking: {"type": "between_tools"}`, which makes the model respond without thinking first, because that combination fails with a 400 error. Adaptive thinking, which is the default, is the mode to use there. The levels concerned are `xhigh` and `max`, values of the effort parameter that the Messages API accepts as `output_config.effort`.